**I was told the Claude TypeScript client is Node-only, so I can't use it in a Cloudflare Worker. True? And who do I tell if my host isn't covered?**

That's not accurate. The Anthropic TypeScript SDK (`@anthropic-ai/sdk`) lists Cloudflare Workers as a supported runtime, along with Vercel Edge Runtime, so both edge targets are available to you. Nitro is supported too, provided you're on v2.6 or greater.

For a runtime that isn't on the supported list, go to the SDK's GitHub repository at github.com/anthropics/anthropic-sdk-typescript. Look for an existing issue about that environment and upvote it, or open a new issue if nobody has raised it yet.